The initiating-coverage report template, part of the equity-research plugin in Anthropic's anthropics/financial-services repository, gives pages 3-5 to Investment Thesis & Risks. Its layout principle for those pages is to intersperse the text with 2-3 charts. Each of the pages should carry both text and graphics; the template says never to have a page with only text or only charts.